**Some of my batched Claude jobs produce very long responses. Can I continue a response in a later request, or raise the timeout so it has more room?**

Continuing works, but changing the timeout doesn't. Resumable Messages, a feature in beta, lets you continue a long response in a later request, and it can be included in a Message Batch. Most beta features are allowed in the Message Batches API in the same way. Server timeout, also in beta, is an exception: a batch request uses the default server timeout, so including `server_timeout_minutes` returns a validation error. Leave that parameter out of batched requests.